The diff tag *proposed* corresponds to a single status in a measured latency search for a Claude API workload, a search in which many changes are weighed against each other on an eval. That status is "not tried", as entered in the options table (one row per lever, or candidate latency change, looked at). The reason recorded beside "not tried" does not alter the tag: a lever skipped as out of budget and a lever skipped for a small expected gain both yield *proposed* diffs. Changes with status kept, dropped or can't tell take *measured* or *quality not checked* instead.